An on-call engineer at a logistics firm opens a trace and cannot tell which records came from the company's dispatch application and which came from Anthropic's side. He has been guessing from timestamps.

OpenTelemetry spans for Claude state their origin in two properties, `service.name` and the instrumentation scope.

| Property | Anthropic SDK spans | Claude API spans |
| --- | --- | --- |
| `service.name` | The application's own `service.name` | `claude-platform` |
| Instrumentation scope | `com.anthropic.sdk.<language>` or `com.anthropic.sdk.cli` | `com.anthropic.claude-platform` |

An SDK scope also carries the package's version, and on a cloud platform's client it has `.<platform>` added to the name. To see only the spans that the Claude API emitted, the engineer filters on `service.name` equal to `claude-platform`. Spans from the Anthropic SDK appear under the dispatch application's service name, and he can pick them out by a scope that starts with `com.anthropic.sdk.`.